**Which imports do I need for a Managed Agents environment in Java, and how do I recognize its ID afterwards?**

All three classes come from one Anthropic Java SDK package, `com.anthropic.models.beta.environments`:

```java
import com.anthropic.models.beta.environments.BetaCloudConfigParams;
import com.anthropic.models.beta.environments.BetaLimitedNetworkParams;
import com.anthropic.models.beta.environments.EnvironmentCreateParams;
```

Note that `EnvironmentCreateParams` has no `Beta` prefix in its class name, even though it belongs to the same beta package. Once `client.beta().environments().create(...)` returns, assign the result to a variable such as `environment` and read the identifier with `environment.id()`. The value begins with `env_`:

```java
System.out.println("Environment ID: " + environment.id()); // env_...
```